An IT administrator at a design agency is asked by colleagues to link Claude with the company's Slack. Before answering, he wants a complete inventory of the actions involved, written out by name, so that he can describe them accurately to the team.

The Claude marketplace page for the Slack connector gives that inventory. It lists 11 tools:

```
slack_send_message
slack_search_public_and_private
slack_search_users
slack_search_channels
slack_search_public
slack_read_channel
slack_read_thread
slack_create_canvas
slack_update_canvas
slack_read_canvas
slack_read_user_profile
```

Every name starts with `slack_`, followed by a verb and its target. Sorted by verb, the 11 tools break down into four that search, four that read, and one each that sends, creates, and updates. The administrator can therefore tell his colleagues that the Slack connector both fetches Slack data and writes to Slack, through messages and canvases.